Strategic Fit Analysis is the part of the Corporate Development (Corp Dev) tear sheet that S&P Global's tear-sheet skill calls its "signature section." The skill lives in the anthropics/financial-services repository, and its Corp Dev variant profiles a company that an internal team may acquire. Strategic Fit Analysis is required and may not be skipped or compressed. It draws on Business Relationships data from S&P Capital IQ to map where the target overlaps with the acquirer and where it complements it.